Hamid generates tool descriptions from his company's function library with a script. When a function has no documented arguments, the script writes `null` for the input description. He also wonders which schema dialect clients will assume, since the script never states one.

Both points are settled by the Model Context Protocol (MCP), specification version 2026-07-28. A tool's `inputSchema`, the JSON Schema that defines its expected parameters, MUST be a valid JSON Schema object, and `null` is not allowed. Hamid's script has to emit an object every time; for a function with no parameters, `{ "type": "object", "additionalProperties": false }` is the recommended form.

As for the dialect, a schema without a `$schema` field is treated as JSON Schema 2020-12. That default covers `inputSchema` and also the optional `outputSchema`, which describes the structure of a tool's output.